**Timeouts for `prompt` and `agent` hooks in Claude Code**

A `prompt` hook, which makes a single LLM call, has a default timeout of 30 seconds in Claude Code. An `agent` hook, the experimental type that spawns a subagent, defaults to 60 seconds, or 30 seconds on `UserPromptSubmit`. Either default can be overridden per hook with the `timeout` field, given in seconds. This handler raises an agent hook's limit to 120 seconds:

```json
{
  "type": "agent",
  "prompt": "Verify that all unit tests pass. Run `npm test` and check the results. $ARGUMENTS",
  "timeout": 120
}
```